Before turning off Anthropic's Compliance API, check whether any job reads plugins, connectors, or connector requests through the Admin API. An inventory script of that kind can lose its access during the off period and regain it when the Compliance API is re-enabled. The jobs affected are those whose keys rely on the `read:compliance_org_data` scope, which can't be used for these Admin API reads while the Compliance API is off.